**Where did the files go, and why all the prompts?**

Deepak asked Claude to add a branch indicator to Claude Code. He uses `acceptEdits` mode, yet Claude Code asked him to approve every file, and afterward he couldn't find those files in his game project's repository.

Claude was writing a mod, a Claude Code plugin whose code runs when events happen (v2.1.287 or later). Each mod Claude writes gets a directory of its own in the session's mods folder, which is `~/.claude/dev-mods/` followed by the session's ID. A full path looks like this:

```text
~/.claude/dev-mods/3f2a9c1e-5b7d-4e8a-9c21-6d0f4b8a7e13/git-branch/
```

The prompts come from that location. The mods folder is a protected path, so in `default` and `acceptEdits` modes Deepak approves each of the mod's files before Claude creates it.